What should each browser step send back? A developer building a surf-school lesson finder returns plain sentences for everything, including the step where Claude asks to see the page.

Claude's browser use tool (`browser_toolset_20260801`) expects content that depends on the member, meaning the browser operation that `claude-opus-5-6` called. `navigate` takes `url` and `type` takes `text`, and both are answered with text such as `typed: beginner`. `screenshot` is answered with a content list holding an image of the captured viewport. In Python, with `png_base64` as the app's encoded capture:

```python
return [
    {
        "type": "image",
        "source": {"type": "base64", "media_type": "image/png", "data": png_base64},
    }
]
```

A real executor, the code that operates the browser, also adds a `browser_state` block to navigation and tab-management results. For `navigate`, that block reports the loaded tab with `tab_id`, `title`, `url` and `active`.